Phase 3 (Scale) of Anthropic's Claude adoption roadmap for financial firms is when plugins and skills that worked during the pilot are rolled out to more teams through admin-managed plugin marketplaces. New hires benefit because they start on day one with already encoded workflows, which the roadmap says makes onboarding faster. Signs to expect in this phase include skills shared across teams and declining support tickets that ask "how do I do this."